Moving added hosts is the opening step of the removal phase in a Claude Enterprise MCP tunnel certificate option change. Docker Compose hosts that you added still use the first install's certificate authority (CA), even with the second install set up. After the second install passes the setup page's tool call test, remove each host and add it again from the second install. Use each host's own name and directory for this.